Say a team wants several Claude Managed Agents sessions to share a persona and a set of capabilities, with one session trying a different model. That session can override `model` (the same holds for `system` and `tools`), and the change applies to it alone. The shared definition, including MCP servers and skills, is stored on a persisted, versioned object that sessions point to by ID. That object is the Agent, served at `/v1/agents`.